**How to Take a Bug from Investigation to Pull Request with Claude Code**

Claude Code is Anthropic's command line tool for agentic coding. These steps follow Anthropic's October 28, 2025 article "Fix software bugs faster with Claude," which recommends the tool when a bug spans an entire codebase.

1. Install Claude Code with npm:

```
npm install -g @anthropic-ai/claude-code
```

2. Launch it inside the project:

```
claude
```

3. Describe the issue. Anthropic says Claude Code does not wait for each next instruction as traditional assistants do. It autonomously reads error traces, analyzes code across files, runs diagnostic tests and implements fixes while you attend to other work. The company claims that this analysis of the codebase and its dependencies cuts typical debugging time from hours to minutes.

4. Review the proposed fix. According to the article, fixes are targeted and follow the project's coding style, conventions and architectural decisions. Every edit is local, permissioned and reversible, and by default Claude Code asks permission before it modifies a file. To get an account of the edits, enter:

```
> Explain the changes you just made
```

5. Validate the result. Claude Code generates and runs tests that check both that the bug is resolved and that surrounding behavior remains stable. One suggested prompt is "Write a test that reproduces this bug."

6. Ship once the tests pass:

```
> Commit these changes and open a PR
```

With that prompt, the article says, Claude Code writes descriptive commit messages and clear PR (pull request) descriptions, and links the changes and tests.